**Q: Two veloVI problems on different datasets: one shows no velocity at all, and the other points backwards. Causes and fixes?**

Both appear in the troubleshooting table of the veloVI reference, which belongs to the scvi-tools skill in Anthropic's bio-research plugin.

For the dataset with no velocity signal, the listed cause is low unspliced counts. Unspliced RNA is the newly transcribed RNA that still contains introns. The suggested fix is to check sequencing depth and to use kb-python, the kallisto|bustools route for generating spliced and unspliced counts, which the reference describes as a faster alternative to running velocyto.

For the dataset with a reversed direction, the table attributes the problem to wrong root assignment, and its solution is to set the root cells manually.